`UNPACK_FOLDER_BLOCKED` is the code that appears under **Couldn’t unpack this export** in the import wizard of Claude Desktop on third-party (3P). It means the app can't use `import-bundles`, the folder in the user's application-data directory where it unzips a chosen export file. One possible cause is that the user's account can't open the folder. The user waits a moment and chooses the file again, and asks an administrator for help if the message returns.